A signed ID token reaches the developer's app only after the user has seen and approved the request. Before that point, the user picks Claude as the login option, signs in, and lands on an approval page from Claude. The page names the app and lists the requested details, which are an account identifier plus the email address and name when the app requests them. Approval sends the browser back to the app's server. This sequence is how Sign in with Claude, in beta, works.